Wanting digests that list open tickets first, the developer of an IT helpdesk agent supplies one line of guidance for its summaries. Since then, some attempts end with `stop_reason: "tool_use"` and no summary.

The agent uses on-demand compaction, the Claude API beta `compact-2026-09-04`. Custom `instructions` there are not appended to the server's summarization prompt. They replace it completely, so nothing in the default prompt still applies. The compaction request also runs with the conversation's `tools`, so the custom text should itself ask for text only and no tool call. Suitable wording:

```text
Summarize the conversation, listing open tickets first.
Reply with text only. Do not call any tool.
```

One exception applies: a blank `instructions` value counts as absent, which leaves the server's own prompt in use.